Cascading delays appear in a multi-agent system when agents communicate over the Model Context Protocol (MCP) and each must wait for a slow peer to finish its reasoning, research or analysis. One remedy is for the host application to poll selected tool calls in the background while the agents remain unblocked. That capability was what SEP-1686 (Tasks), dated 2025-10-20, offered for the problem. The proposal is preserved as a historical record of the experimental tasks feature in the `2025-11-25` specification.